**Redis or a database for Zoom tokens**

*We already run Redis and MySQL. Does it matter which one holds our Zoom OAuth tokens?*

It depends on the flow, says the Zoom plugin's zoom-oauth skill. Server-to-Server (S2S) OAuth, used for backend automation on your own account, has a single token for the entire account. The skill pairs that with Redis, treating the storage as ephemeral. User OAuth, where individual Zoom users authorize your app, produces tokens per user, and the skill recommends a persistent database for those, with MySQL as its example. With both systems available, put the account-wide S2S token in Redis and the per-user tokens in MySQL. The skill's two matching examples are `examples/s2s-oauth-redis.md` and `examples/user-oauth-mysql.md`.